**I'm the owner of our Claude Team organization. How do I make NPI lookups available to my team?**

Add the NPI Registry connector, which lets Claude validate, look up and search US healthcare providers by National Provider Identifier (NPI). On Team and Enterprise plans, an organization owner does this in four steps:

1. Navigate to Admin settings > Connectors.
2. Click "Browse connectors".
3. Click "NPI Registry".
4. Click "Add to your team".

This owner path differs from the one for individual Claude users, who go to Settings > Connectors, find "NPI Registry" and click "Connect".